# Five misconceptions about Anthropic-provided tools on Claude Platform

**"Any tool that runs code needs a sandbox on my side."** The code execution tool runs server-side, which leaves no client-side sandbox to manage. A developer who adds it to a Claude API request does not have to host the environment where Claude's Python runs.

**"Anthropic-provided means Anthropic-executed."** The text editor tool and the bash tool are client-executed, meaning that your application carries out their calls. It therefore controls which files and commands are accessible. If such an agent operates on untrusted code, give it a constrained working directory and a command allowlist.

**"The browser use tool brings its own browser."** Your application supplies and controls the browser. It drives that browser and sends screenshots or page state back to Claude.

**"The computer use tool covers everything, so it is the best default."** The first half has some truth: by working a full desktop through screenshots, mouse and keyboard, Claude can drive any application a human can, and this subsumes most other tools. The conclusion does not follow. Computer use is the slowest option, as a new screenshot is typically needed after each batch of actions. Choose a narrower tool when one handles the use case, and turn to computer use when nothing else fits.

**"An agent will remember what it learned in an earlier session."** Facts held in the context window are lost when it resets. The memory tool addresses this by giving Claude a place to record facts and look them up later. Add it wherever prior sessions matter, as in a support agent that should know about a returning customer's earlier issues or a project assistant that tracks last week's decisions.